A concert venue's agent checks seat availability with a read-only credential. One tool, which places holds on seats, answers with an `insufficient_scope` error. The developer considers letting tools ask for the extra permission when they need it.

Self-hosted Claude Managed Agents supports this through `allowed_step_up_scopes`, an optional field of an entry in `agent_identity.wag.authorization_servers`, the list of OAuth authorization servers used for workload authorization grants. The field lists values beyond the credential's scope that an MCP server can request with an `insufficient_scope` error. It has no default.

The reach is wider than one tool. If the authorization server allows it, any MCP server under the entry can add the listed values to any agent's token, and no person approves the addition. Before listing a seat-hold scope, the developer should check which MCP servers the entry's `urls` prefixes cover and whether every agent should be able to gain that scope.